**Q: A teammate says that wrapping a password in XML tags makes it safe to let Claude log in during computer use. True?**

The tags are the recommended format, but the risk remains. When Claude has to log in through the computer use tool, you supply the username and password in the prompt inside XML tags such as `<robot_credentials>`:

```text
<robot_credentials>
username: YOUR_USERNAME
password: YOUR_PASSWORD
</robot_credentials>
```

Running computer use inside applications that require login increases the risk of bad outcomes caused by prompt injection. Read Anthropic's guidance titled "Mitigate jailbreaks and prompt injections" before you hand the model any login credentials.